Claude Cowork automations save Kate Hostetler a substantial amount of time, by her own estimate. The Senior Product Marketing Manager at Miro told Anthropic, in a customer Q&A, that her automations "easily save me several hours a day." She named the tasks behind that figure as triaging Slack and email, prepping for meetings and keeping projects documented.